During a screen-shared demo, a developer at a pet-insurance comparison site flashed a terminal that showed the secret her chatbot uses to call Claude. She has issued a replacement and now wants the old one switched off from a script, with a label that tells teammates why.

Both changes go through the API key update call of the Claude Platform Admin API. In the Python SDK, it takes the key's ID (`apikey_...`), `status="inactive"` to deactivate it and `name` to rename it:

```python
client.beta.organization.api_keys.update(
    "apikey_...", status="inactive", name="Exposed in demo"
)
```

The script authenticates with an admin credential, for example an Admin API key (`sk-ant-admin...`) that the default client reads from `ANTHROPIC_API_KEY`. SDK releases from August 26, 2026 on include `client.beta.organization`. In the TypeScript SDK the sub-resource is camelCase, `apiKeys`.